Generating study material, seeing what exists and saving new items are separate jobs with separate tools when Claude is connected to a Kuliko study library. Generation is handled by `generate_learning_resources` and listing by `list_learning_resources`. Saving is split three ways, among `save_flashcards`, `save_notes` and `save_html_artifact`. The plugin that supplies these five tools is Kuliko AI.